**Timeline: the planned arc of the session "Building with Claude on Google Cloud"**

The Code w/ Claude 2026 session "Building with Claude on Google Cloud" was announced with a clear beginning, middle and end. The stages below follow its published description, which sets out what the presenters intended to do.

**At the start: zero.** The description opens with the line "A live build from zero to deployed in thirty minutes." The project begins from scratch, and it is built live.

**During the build: a feedback app takes shape.** A feedback app is the thing under construction. The presenters describe the effort as reaching across five roles and through the full software lifecycle. For this work they name five ingredients:

1. Claude
2. Google Cloud
3. Subagents
4. MCP servers
5. Custom skills

The first two appear in the session's title, and the description says that they are used alongside the other three.

**By the thirty-minute mark: deployed.** Deployment is the stated finish line of the live build, and half an hour is the time in which the presenters aim to reach it.

**At the end of the session: attendees try it.** The description closes by addressing the audience directly: "You can test the finished app at the end of the session." People who attend this Code w/ Claude 2026 session are thus offered a chance to try the feedback app that was built with Claude and Google Cloud while they watched.